A model gateway sells other companies raw access to Claude through its own API keys and billing. One buyer, a large and well-known travel company, has heard that vendors can send a link to apply for no data retention and asks for one.

The gateway can't help this way. On Claude Platform, a company that buys API access from a vendor corresponds to a `passthrough` user profile, and such a company can't get zero data retention (ZDR) through the path where end customers apply to Anthropic from an enrollment link. Being established and easy to verify doesn't change that. The application is for an end customer that has a direct agreement with the vendor and uses the vendor's product for its own internal business use; user profiles on that path have `access_type` set to `application`.